Applying one more content change to every leftover failure treats grader errors, harness faults and noise as if they were missing facts. When an eval hill-climb on a Claude-powered app stops improving, the better use of a round is to learn how many failures share each root cause and give every cluster its own remedy. Because that round changes no content, its `vN/change.md` file carries the per-bucket tallies where a diff would usually sit. This is the categorization round of the `/claude-api hillclimb` workflow, and it lasts a single round.